The demo script for a cover-letter helper calls for a typewriter effect: as Claude fills in a job site's form, the audience should watch the text appear letter by letter. The developer enables streaming, but the text for each form action shows up in one burst.

Nothing is broken. The browser use tool (`browser_toolset_20260801`) supports whole-input streaming only. Each call to a member tool, such as `type` or `navigate`, carries its arguments in `input`, and a streaming client gets that `input` as one complete `input_json_delta` event, never as a series of fragments. Adding the `fine-grained-tool-streaming-2025-05-14` beta header won't help, because a request that combines it with the toolset fails with an `invalid_request_error`. The developer's handler should treat the single delta as the member call's full arguments, and the demo's own interface can animate the text after receiving it.